After an employee complaint arrives, Marcus must look into it over several weeks. He will gather emails and interview notes, check what witnesses said, write up his analysis and later brief an executive.

The Employment Counsel Plugin (`employment-legal`) in Anthropic's anthropics/claude-for-legal repository has five internal investigation skills for this work:

```
/employment-legal:investigation-open
/employment-legal:investigation-add
/employment-legal:investigation-query
/employment-legal:investigation-memo
/employment-legal:investigation-summary
```

Marcus uses `investigation-open` to open a new internal investigation matter. With `investigation-add` he adds documents, interview notes or observations to the open investigation. When he needs to check something, `investigation-query` lets him ask questions against the investigation log.

For the write-up, `investigation-memo` drafts or updates the privileged investigation memo. Finally, `investigation-summary` drafts an audience-specific summary from that memo, which suits the executive briefing. Both documents are drafts for attorney review.